**Questions and answers: where regulatory-legal setup relies on the user**

These answers concern `/regulatory-legal:cold-start-interview`, the skill that sets up the regulatory-legal plugin in Anthropic's claude-for-legal repository.

**Does one definition of "material" fit every company?**
No. The skill states that companies calibrate very differently, and it offers a contrast: "a company under a consent decree cares about speeches; a company the agency has never heard of can ignore them." Materiality here means how urgently a regulatory development should reach the user.

**Why is the user asked for feed URLs?**
Feed URLs change, so Claude is instructed not to rely on a cached list. For regulators other than US federal agencies, such as state AGs, the CPPA in California, EU DPAs, sector-specific bodies and non-US regulators, Claude requests the user's preferred URL or points to the agency's website. When no free feed is known, it flags the regulator, asks how the user currently follows it, and records manual entry (pasting items in by hand) as the fallback.

**Must policy ownership be listed from scratch?**
Not when an index exists. Claude's first question in the policy-library step is whether a spreadsheet, wiki page or table of contents already maps policies to owners, and a shared one is imported. Without it, Claude asks about location (Drive, SharePoint, Confluence or Notion), any naming convention or index, and the owner of each policy, so that gaps go to the right person.

**Can the answers be shared with colleagues?**
Yes, through two conditional offers. A user who uploaded no materiality criteria is offered a standalone rubric (immediate vs. digest vs. FYI) that gives the team one calibration. A user who uploaded no policy index is offered a policy-ownership index meant to orient a new GC or compliance hire on day one.